Location scouts at a film production company use a Python assistant on `claude-opus-5-6`. One tool builds a sun-path simulation for a site and is slow. The developer would like Claude to carry on comparing permits and travel times in the meantime, yet the conversation sits idle until the simulation returns.

The feature that fits this goal is async tools, a Messages API feature that lets Claude keep working while a slow tool runs. The assistant, however, is built on the SDK tool runner (beta), the helper that executes tool calls and relays results automatically, and the runner doesn't support async tools. Under the runner, Claude waits for each tool's result, which explains the idle time. To use async tools, the developer drops the runner for this assistant and writes the tool loop by hand.